**Q: One agent refuses to start sessions now that we've moved self-hosted Claude Managed Agents from 0.16.0 to 0.20.0. Its custom tools are `get_invoice` and `ant__refund`. What's wrong?**

`ant__refund` is the problem. Releases after 0.17.0 stopped allowing custom tool names that begin with `ant__`, and an agent with such a tool can't start sessions. The repair has three parts:

1. Create a new agent version in which the tool has another name, such as `issue_refund`.
2. Point your coordinators and clients to that new version.
3. Make clients handle both `ant__refund` and the new name until existing sessions end.

`get_invoice` doesn't use the prefix, so this rule doesn't affect it.